# One sprint in Canopy, from planning to review

The Canopy build plan in Anthropic's archived anthropics/riv2025-long-horizon-coding-agent-demo repository specifies a JIRA-like app for an autonomous coding agent to build. Its sprint features can be laid out in the order a team would meet them.

**Before the sprint.** The sprint planning view shows capacity as the story points available. A planner filters the backlog by epic, label or similar, drags issues across to the sprint or adds selected ones in bulk, and can auto-assign them according to who owns each component. Committed points are displayed against capacity, and a warning appears if the commitment exceeds it.

**At the start.** The "Start Sprint" button makes the sprint's status active.

**During the sprint.** The burndown chart tracks remaining story points on the Y-axis over sprint days on the X-axis. An ideal line, drawn gray and dashed, runs beside the actual line, and scope changes are indicated. Cumulative flow, an area chart of status over time stacked by status category, shows bottlenecks visually. Pie charts divide issues by type, priority, assignee and label, and clicking a slice filters the board.

**On review.** The sprint report lists issues completed, issues not completed and carried over, and issues added or removed during the sprint. It also gives a commitment accuracy percentage.

**Across sprints.** Velocity is shown as a bar chart covering the last 5–10 sprints, with committed and completed story points compared and a line marking average velocity.